**Q: How do I ask Palmate to change something in my bot from Claude?**

Use the `/change-request` command from the Palmate plugin for Claude:

```
/change-request
```

The command asks Palmate for a change to your bot or project. Palmate calls such a request a change request. Asking for changes this way is one of the three things the plugin's marketplace listing offers, alongside reading your chatbot projects, conversations and statistics and running your WhatsApp templates and campaigns. The plugin has a second command, `/request-status`, for checking on change requests afterwards.